**Parallelization as a multi-LLM workflow**

A multi-LLM workflow solves a task with several model calls instead of one. The Claude Cookbook notebook "Basic workflows", published December 19, 2024, presents three such patterns in Python: prompt chaining, parallelization and routing. Each one trades cost or latency for potentially better task performance. The notebook's implementations are samples meant to demonstrate core concepts, and they are not production code.

Parallelization distributes independent subtasks across multiple LLM calls and processes them concurrently. The key condition is independence. When one prompt applies to several inputs and no answer needs the result of another, the calls have no reason to wait for each other.

The notebook illustrates the pattern with a stakeholder impact analysis, which asks how market changes will affect different groups. There are four inputs, each a multi-line string that names a group and lists three bulleted concerns:

- **Customers** are price sensitive, want better tech and have environmental concerns.
- **Employees** have job security worries, need new skills and want clear direction.
- **Investors** expect growth, want cost control and have risk concerns.
- **Suppliers** face capacity constraints, price pressures and tech transitions.

The task qualifies because the analysis for investors can be written without reading the one for suppliers, so the groups are analyzed concurrently.

In the notebook's recorded sample output, every analysis followed the concerns of its own group and paired prioritized impacts with recommended actions. The Employees analysis, for instance, treated job security first, then the skills gap, then strategic direction, which matches the three bullets in its input. The Suppliers analysis addressed capacity constraints, price pressures and technology transitions.